The user profile filter on the Admin API's External Storage listing (`GET /v1/organizations/external_storage`, which lists Enterprise Frontier Safeguards buckets) selects results by customer. Its name depends on the client:

| Client | Filter |
|---|---|
| Python, TypeScript, Ruby | `user_profile_ids` |
| C# | `UserProfileIds` |
| Go | `UserProfileIDs` |
| PHP | `userProfileIDs` |
| Java | `.addUserProfileId()` |
| Rust | `.user_profile_ids()` |
| CLI | `--user-profile-id` |